**Can I generate `state` and `nonce` once and reuse them for Sign in with Claude?**

*I was going to put them in config. Also, what are they for?*

Don't reuse them. In the Sign in with Claude beta, your back end creates three new random values for each sign-in and stores them with that user's browser session. Each is used later in the five-step flow:

- `state` is checked in Step 2, when the callback from `auth.claude.com` arrives. It must match the value held in that browser's own session.
- `nonce` is checked in Step 4, when you validate the ID token.
- The Proof Key for Code Exchange (PKCE) code verifier is sent in Step 3, when you exchange the authorization code for the ID token. Only its `S256` hash goes out in Step 1.